The image-to-CAD workflow, a predetermined series of steps built with the Claude API, turns an image of an object into a 3D model in four steps:

1. Feed the image to Claude and ask it to describe the object.
2. Ask Claude to model the object with the CadQuery library, based on that description.
3. Create a rendering.
4. Ask Claude to grade the rendering against the original image.

If the grading finds issues, the workflow loops back to the modeling step to fix them.